Ordinary text and a model's thinking come in different block types in the Python Agent SDK, and the field names differ too. Plain text is read from `text`, the only field of `TextBlock`. Thinking content, which exists for models with thinking capability, is read from `thinking` on a `ThinkingBlock`; that dataclass also carries a second string called `signature`.

```python
if isinstance(block, TextBlock):
    print(block.text)
elif isinstance(block, ThinkingBlock):
    print(block.thinking)
```